**An undo button leaves some files as they were**

Hannah's website editor has an undo button that rolls back the agent's file changes. On her Mac, with commands running in a sandbox, she presses it and finds that a few files didn't change, although her app announced a full restore.

Her button calls `rewindFiles()` in the Claude Agent SDK for TypeScript. Version 0.3.326 changed `rewindFiles()` on macOS, Linux and WSL to leave some files untouched when the sandbox is on, and to report those files as skipped.

Hannah should read the skipped files that the call reports and list them for the user instead of declaring that everything was restored. One later change also affects the button: version 0.3.331 changed `rewindFiles()` to refuse under a managed `fileCheckpointingEnabled: false`.